**Regular security audits of MCP servers**

Regular security audits, as Anthropic's guide "Scaling agentic coding across your organization" describes them, are quarterly reviews of all approved MCP (Model Context Protocol) servers. Each review checks for security updates, vulnerability reports and changes in vendor security practices. The guide also recommends maintaining an integration lifecycle, one that includes deprecation plans for tools that don't meet evolving security standards.